Annotating variants in an nf-core/sarek 3.7.1 run is handled by `snpeff`, for functional annotation, or `vep`, the Variant Effect Predictor. Copy number work has its own group of tools: `ascat` covers copy number, `controlfreec` does CNV (copy number variation) detection, and `tiddit` sits in that same CNV caller group although its description is SV (structural variant) calling. This grouping comes from the sarek reference file in the Bio-Research plugin published by Anthropic.